**`current_usage` in the status line input**

`current_usage` is a field of Claude Code's status line input, the data passed to the status line. It was added in version 2.0.70 and enables accurate context window percentage calculations. It followed an earlier change to the same input: version 2.0.65 had added context window information there.